**The `recommendation` object in `waypoints/assessment.json`**

`recommendation` is the part of the Prior Authorization Review skill's `waypoints/assessment.json` (anthropics/healthcare) that stores the proposed outcome. It holds a decision, a confidence level, a 0-100 `confidence_score`, a rationale, a `criteria_met` count in N/N form and the documentation gaps.

```json
"recommendation": {
  "decision": "APPROVE/DENY/PENDING",
  "confidence": "HIGH/MEDIUM/LOW",
  "confidence_score": 0-100,
  "rationale": "...",
  "criteria_met": "N/N",
  "gaps": [{"what": "...", "critical": true/false, "request": "..."}]
}
```

According to the skill's README, these are draft recommendations that require human review, and in default mode the AI recommends only APPROVE or PEND, never DENY.